**Do I need to file a request or change any code to get the higher Claude Sonnet and Claude Haiku rate limits a coworker mentioned?**

No action was required. On June 26, 2026, Anthropic raised rate limits across the Claude API, and Claude Sonnet and Claude Haiku limits were brought up to match Claude Opus at every usage tier. The match was not reserved for the top tier.

No organization received lower limits than before in that change. If your client throttles itself using Sonnet or Haiku numbers written down before June 26, 2026, compare them with the current limits shown in the Claude Console at platform.claude.com/settings/limits.